"Prompt evaluations" and "Prompt engineering" are consecutive modules in the Claude Academy course "Claude with Amazon Bedrock". The first teaches a typical eval (evaluation) workflow, generating test datasets, running the eval, model-based grading and code-based grading. The second covers being clear and direct, being specific, structuring prompts with XML tags and providing examples. Each module finishes with its own quiz.